The audience of a Claude Tag gateway, one of the values the gateway sample verifies on each incoming token, is the gateway's https root URL with no path or query string. The console's connection check sends its requests to that address itself. Only that address form is accepted by the console, whether or not the check is skipped. According to the README of anthropics/claude-tag-wif-gateway-sample, skipping is meant for a gateway that is not yet reachable from the internet, and in that case no check runs.